**Four mistaken beliefs about the `ant` CLI and Claude Models on Google Cloud (Anthropic managed)**

**"Whatever credential options the SDK client has, the CLI has too."** The SDK client can take a token provider, a Google credentials object or a setting that skips authentication. `ant` takes none of those. When it uses this offering, its token always comes from Application Default Credentials (ADC).

**"`--workspace-id` picks the workspace."** For this offering it causes a problem instead. The CLI sends the value of `--workspace-id` or `ANTHROPIC_WORKSPACE_ID` as an `anthropic-workspace-id` header, and requests to Claude Models on Google Cloud (Anthropic managed) must not include that header. Leave both unset, and name the workspace with `--google-cloud-workspace-id` or `ANTHROPIC_GOOGLE_CLOUD_WORKSPACE_ID`.

**"`--base-url` redirects the traffic."** Requests for this offering aren't sent to `--base-url` or `ANTHROPIC_BASE_URL`. The SDK client matches the CLI on this point: it ignores `ANTHROPIC_BASE_URL`. The CLI flag for this offering's base URL is `--google-cloud-base-url`.

**"Old Anthropic credentials are harmless."** That holds for `ANTHROPIC_API_KEY` and `ANTHROPIC_AUTH_TOKEN` in the SDK client, which ignores them. With `ant`, a leftover API key, authentication token, configuration profile or federation variable can be used in place of the Google Cloud settings. It can also halt the CLI with an error. Two examples are an incomplete set of Anthropic's federation variables and a profile name that doesn't exist. When more than one credential is set, `ant` prints a note naming the one in use, which is the place to look when a call runs under an unexpected identity.